Who supplied the secret inside a link matters on Claude Platform. When a URL seems to contain a password or API key, the web fetch tool retrieves it only if that credential is present in the system prompt or in a user message's text. Presence in a tool result alone is not enough, and the remedy is to place the URL in a user message. The system prompt helps only with the credential, since a URL found solely there remains unfetchable. The refusal over a credential carries the code `url_not_allowed`.